**The values `efs-2026-10-01` and `2026-10-21` in storage deletion requests**

`efs-2026-10-01` is the beta value, and `2026-10-21` the version value, that Anthropic's curl examples send when deleting External Storage in the Claude API. The beta value goes in the `anthropic-beta` header, whose type is an array of `AnthropicBeta` values. The date goes in `anthropic-version`, a string header that is optional. Both are request headers of the beta Delete External Storage endpoint.

```bash
-H 'anthropic-version: 2026-10-21' \
-H 'anthropic-beta: efs-2026-10-01'
```